**When `permissionMode` is ignored: `bypassPermissions`, `acceptEdits` and auto mode**

`permissionMode` is the frontmatter field that selects a Claude Code subagent's permission mode, but three modes of the main conversation override it. If the main conversation is in `bypassPermissions`, `acceptEdits` or auto mode, Claude Code disregards the field and the subagent runs in that same mode. Running under `bypassPermissions` does not rule out every prompt: some actions are not auto-approved by any mode, and a subagent whose tool call is one of them can still ask for permission.